**A test call through our Claude Enterprise MCP tunnel left no `request completed` line. How far back should I read, and in which containers?**

Read 15 minutes of history from two logs: the tunnel client's (`tunnel-client`) and the proxy's (`mcp-proxy`). With Helm, substituting your install's name if it isn't `mcp-tunnel`:

```bash
kubectl -n mcp-tunnel logs -l app.kubernetes.io/component=gateway -c tunnel-client --prefix --tail=-1 --since=15m
kubectl -n mcp-tunnel logs -l app.kubernetes.io/component=gateway -c mcp-proxy --prefix --tail=-1 --since=15m
```

With Docker Compose, in the deployment directory:

```bash
docker compose logs --since 15m tunnel-client
docker compose logs --since 15m mcp-proxy
```

With both logs in hand, work through the client's connection to Anthropic, the TLS handshake, and the proxy's routing, in that order. A research preview tunnel must be on release 3.0.0 or later for these steps to apply.